`SELF_HOSTED_AGENT_PROXY_HOOKS_DIR` gives Claude Code's self-hosted Agent Proxy the absolute path of its hooks folder, which a request hook needs. Under systemd, add it with `sudo systemctl edit agent-proxy`. Also raise `TimeoutStopSec` to the request hook's timeout plus 15 seconds when that total is more than 30 seconds. With the default 30-second hook timeout, the total is 45:

```
[Service]
Environment=SELF_HOSTED_AGENT_PROXY_HOOKS_DIR=/etc/agent-proxy/hooks
TimeoutStopSec=45
```

Keep the example unit's restart, stop, and out-of-memory lines.